**Q: Doesn't the Bio-Research plugin's parameter skill bring up Illumina as a cautionary tale, where short reads held the field back?**

It uses Illumina to argue the reverse. Phase 4 of the Parameter Fixation Strategy, in the scientific-problem-selection skill of Anthropic's Bio-Research plugin, presents Illumina's next-generation sequencing approach of many short reads as a case of constraints driving innovation. By the skill's account, short reads at first looked like a limitation and seemed inferior to long reads. They then spurred computational methods such as assembly algorithms, novel applications including RNA-seq, ChIP-seq and ATAC-seq, unexpected uses such as protein folding via sequencing, and biochemical creativity to work within the constraints.